MSApps Mac Agent Hygiene describes its way of working as "Plan first, apply on confirm." The plugin, which is listed in the Claude marketplace and keeps a Mac running Claude Code agents from filling its disk, first produces a plan. It applies that plan once the plan has been confirmed.